Nothing was deployed overnight, yet the logs of a freelance invoicing tool show one customer's login renewal failing while everyone else's succeeds. The tool lets customers log in with their Claude accounts, and its developer starts searching his token code for a bug.

The cause may be something the customer did. In Sign in with Claude, a beta service on Claude Platform, a refresh can fail with `invalid_grant` because the user unlinked the app. Users do that on claude.ai in **Settings > Account**, under **External apps you signed in to with Claude**. Unlinking ends the sign-in connection, the lasting link between app and account, and the refresh token stops working at once. Anthropic sends the app no notice.

The invoicing tool should treat the customer as signed out and send them to sign in again with offline access, the permission that lets it keep access. Approving it creates a new connection.